Opening a Terraform state file for an agent setup, you can read the system prompt word for word, but you won't find the GitHub repository token that the deployment uses. Custom tool schemas, memory content, and skill files written as `content` are readable too, while vault credential secrets are absent. The difference comes from how the beta Anthropic Terraform provider defines its Managed Agents resources: the token and the vault secrets are write-only arguments, which go to the API without being stored in state or plans.